**I'm new to front-end work and my layout needs to hold up on phones. Can Claude check that in Chrome for me somehow?**

It can with the Chrome DevTools plugin (chrome-devtools-mcp) from the Claude marketplace, which lets a coding agent control a live Chrome browser. The plugin can emulate mobile devices and custom viewports to test responsive designs, meaning layouts that adapt to different screen sizes. A viewport is the visible area of the page in the browser. Since the plugin also captures screenshots, you can have Claude show you the result, as in the listing's example prompt: "Take a screenshot of the homepage on a mobile viewport".